The Eno.vn plugin for Claude Code ships with four components. One is a connector named "Eno Vn", which connects to eno.vn, the marketplace in Vietnam. The other three are skills: chat-and-offers, find-a-rental and sell-on-eno. They deal respectively with conversations and offers, finding a place to rent, and managing a shop's listings.